**Which agents should get automatic summarizing**

Amara oversees several Python agents at a logistics firm. One reconciles shipments through database queries and carrier API calls, another sorts files, and a third relies on server-side web search and server-side extended thinking. All run long, and she wants to know where history can be trimmed automatically.

The feature is automatic context compaction: the `compaction_control` parameter of `tool_runner` in the Anthropic Python SDK (0.74.1 or later), which replaces history with a summary when a token threshold is exceeded. According to the Claude Cookbook (November 2025), it works best with client-side tools, standard agentic workflows with regular tool use, file operations, database queries and API calls. Her first two agents qualify.

The third does not. Server-side extended thinking and server-side web search tools were listed as poor fits, because cache tokens accumulating across server-side sampling loops can trigger compaction too early.